# Annotated Bash script: a connector snapshot with a key that has no organization of its own

This script saves what a Claude Enterprise organization has enabled and blocked. It calls the Admin API's Connectors API with a Compliance Access Key holding `read:compliance_org_data`, which works while the Compliance API is on.

```bash
get() {
  curl --fail-with-body -sS \
    "https://api.anthropic.com/v1/organizations/$1?organization_id=$ORG_ID" \
    -H "x-api-key: $ANTHROPIC_COMPLIANCE_ACCESS_KEY" \
    -H "anthropic-version: 2026-10-21" \
    -H "anthropic-beta: ce-connectors-2026-09-16"
}

get "connectors" > connectors.json
get "connectors/$CONNECTOR_ID/rbac_roles" > roles.json
get "connector_request_blocks" > blocks.json
get "connector_request_blocks/$DIRECTORY_CONNECTOR_ID" > one_block.json
```

**The query parameter** is built into the helper because a key with no organization of its own must pass `organization_id` on every Connectors API and Plugins API read. A key restricted to one organization could read only that organization.

**The beta header** is also in the helper, so no call can drop it and receive 404 Not Found. The API is in beta for Claude Enterprise organizations, and those with HIPAA readiness enabled can't use it.

**`connectors.json`** lists the organization's connectors, Anthropic-added ones included, each with whether it's on, its restricted tools and who added it. Members are identified by user ID, name and email address. **`roles.json`** shows what each custom role allows on a single connector.

**The two variables differ.** `CONNECTOR_ID` is a connector's `id`. `DIRECTORY_CONNECTOR_ID` is the `directory_connector.id` of a block or request, which the block and request paths expect.

**`blocks.json`** names the connectors blocked from requests. It helps when reading the Activity Feed, where `admin_connector_request_resolved` with `decision` set to `dismissed` can mean that a key or an owner denied a request or that a block was set.